**Q: What kinds of checks ship with the Verifiable React workshop app from Anthropic? I'm curious whether accessibility is covered or whether it's only props validation.**

Accessibility is covered, as one of four pluggable verifiers in `src/verify/verifiers/` of the Verifiable React sample (anthropics/cwc-workshops). Each verifier is independent of the components. It inspects a mounted unit, meaning a registered component or feature, and returns structured `Check`s.

- `schema` confirms that props match the unit's Zod schema.
- `invariants` confirms that the unit's declared predicates hold.
- `dom-contract` confirms that the `data-verify-*` state attributes are present and self-identifying.
- `a11y` confirms that buttons are named, inputs are labeled and images have alt text.

Props validation is therefore only the job of `schema`, while the other three cover declared predicates, the DOM contract and accessibility.